**Zoom Phone Environment Variables (reference file)**

`skills/phone/references/environment-variables.md` is a reference file in the Zoom Phone skill of the partner-built Zoom plugin for Claude, kept in the anthropics/knowledge-work-plugins GitHub repository. It tabulates the standard `.env` keys for a Zoom Phone integration and gives, for each key, whether it is required, what it is used for and where its value is found. The keys cover three areas: OAuth credentials such as `ZOOM_CLIENT_ID`, webhook signature verification through `ZOOM_WEBHOOK_SECRET`, and Smart Embed settings such as `ZOOM_PHONE_SMART_EMBED_ORIGIN`.